The write-spec skill of Anthropic's product-management plugin sets a condition on a spec's open questions, the questions that need answers before or during implementation. They should be genuinely open. Any question that can be answered from context is to be left out of the list, in the skill's words: "do not include questions you can answer from context."